A script that reruns over a list of new hires' email addresses will meet people who were invited on the first run and people who have since joined the Claude Enterprise organization. The Admin API rejects a new invite for either kind of address: one with an invite still pending, or one held by a member. The response identifies the resource that already exists, and `POST /v1/organizations/invites` returns it with status 400.